**Stop repeating the same corrections**

Mei, a senior product manager at a shipping marketplace, fixes the same things in every feedback summary. She explains her team's severity scale, asks for her preferred layout and names the places to look. She keeps those corrections in a text file for pasting.

Skills in Claude Cowork can hold those standards. A plugin skill, such as `/synthesize-research` from the Product Management plugin, is a starting point that she can customize with her own practices and expertise. She can also save what she has done in a task as a skill of her own. Once a session has produced a brief she likes, she tells Claude:

```
Make what we've done in this task so far into a skill, or edit the /synthesize-research skill with my feedback.
```

After a few minutes of conversation, the skill runs with her standards from then on.